**Enterprise Owner, yet no tunnel settings in sight**

Role and plan aren't the whole test for seeing MCP tunnel settings in claude.ai. Besides being an Owner of an Enterprise plan organization, you need an organization whose compliance configuration doesn't exclude tunnels. With all of that satisfied, the remaining step is a request to your Anthropic account team for MCP tunnel access. These checks apply when **Organization settings** lacks the **Tunnels** page or the link to it leads to a different settings page.